A newly appointed admin at a design agency has a restricted Stripe key in hand and a request from the accounts team: let Claude answer billing questions in their channel. He does not know where in the settings the key belongs.

It belongs in the Stripe connector for Claude Tag, which he adds in these steps:

1. Go to **Organization settings > Claude Tag > Claude's connectors**.
2. Click **Add**.
3. Select **Stripe**.
4. Fill in the connect form. The key goes in **Claude's secret key**, and **Allowed websites** is preset to `api.stripe.com`.
5. Click **Connect** to save the connector.

He should pause before the last step. The first credential added for a service from this tab is on in every workspace and channel as soon as it is saved. To limit it to the accounts team, he checks where a new connector applies before saving.